**Agent work that runs for days or weeks**

When an agent built on the Claude API works over days or weeks, it needs a way to keep its progress outside the active context window. Among the three context-management primitives (compaction, tool-result clearing and memory), the first one to try for this workload is the memory tool, which saves structured notes to persistent external storage. While testing it, check how much overhead the extra tool calls add. Also check whether stored notes have gone out of date because the underlying facts changed. The Claude Cookbook offers this pairing as a starting hypothesis.